**Uploading a file once instead of sending it with every request**

An app built on the Claude API can avoid attaching the same long PDF to request after request. It can hand the file to Anthropic a single time and afterward point to the stored copy with a short file ID. The feature that provides this storage is the Files API, a part of the Claude API. Each later request carries only the ID where the full file used to go. This shrinks the request but does not lower its cost, since Claude still receives the whole file as input tokens.